**I'm curious about the backstory here. How did tl;dv get started, and what pushed it toward Claude in the first place?**

tl;dv, a meeting intelligence platform, emerged in the wake of the 2020 remote work boom, when there was a growing need to manage virtual meetings efficiently. Its first offering was automated recording, transcription and summarization of video meetings. Anthropic's case study on the company says tl;dv soon saw that AI could change its platform, but it faced challenges in delivering insights to users that were fast, accurate and actionable. Those difficulties were the point at which tl;dv turned to Claude to power its next generation of meeting intelligence.